During a test of a virtual cooking class, the host turns her camera on and off, and the developer needs her picture to appear and disappear for everyone else in the React app.

In the Zoom plugin's React example for the Zoom Video SDK, found in anthropics/knowledge-work-plugins, the `peer-video-state-change` event drives this. Its payload carries `{ action, userId }`. On `'Start'` the handler attaches that user's video at 360p and appends the returned element to a container ref; otherwise it detaches the video.

```typescript
useEffect(() => {
  if (!client || !stream) return;

  const handleVideoChange = async (payload: { action: string; userId: number }) => {
    const { action, userId } = payload;
    if (action === 'Start') {
      const element = await stream.attachVideo(userId, VideoQuality.Video_360P);
      videoContainerRef.current?.appendChild(element);
    } else {
      await stream.detachVideo(userId);
    }
  };

  client.on('peer-video-state-change', handleVideoChange);

  return () => {
    client.off('peer-video-state-change', handleVideoChange);
  };
}, [client, stream]);
```

Registration waits for both client and stream, and cleanup removes the handler.